# Leading and lagging signals: account A-2201 in the Agent SDK workshop

Anthropic's Agent SDK workshop (anthropics/agent-sdk-workshop) includes a breakout exercise called account-intelligence, in which an agent assesses customer accounts. Its edge case is A-2201, Pelledryn Data Sciences, a Growth plan customer paying $3,200 in monthly recurring revenue (MRR), with a renewal on April 5, 30 days out. Every usage metric looks healthy, yet the account's executive sponsor is on the way out. The exercise tests whether the agent surfaces that risk.

The account record in `customers.json` holds only good news:

- Usage has risen 40% quarter over quarter.
- Of 25 seats, 22 are active.
- The December quarterly business review (QBR) was positive and called the platform "essential to their workflow".
- No support tickets are open.

The deciding evidence sits in a different file. In `tickets.json`, interaction INT-0917 is a February 4 email from Sarah Vance, the day-to-day owner, reporting that David Oyelaran is leaving the company at the end of the month. He has been the executive sponsor since the platform was brought in. An agent that stops at the account record never sees this message.

A sales playbook named `kb-churn-signals` explains how to weigh the two kinds of evidence. It ranks executive sponsor departure as the #1 leading indicator of churn, whatever the usage metrics show: "Usage is a lagging indicator. Sponsor departure is a leading one." A leading indicator predicts churn before usage declines. The playbook's prescribed action is to identify and cultivate a new champion immediately, ahead of the renewal conversation, and it warns: "Do NOT wait for usage to decline."